**Our internal knowledge-base tool dumps huge chunks of text back into the conversation. Is prompt caching any use for tool output, or is it meant for other things?**

Tool output is a good place for it. When a tool run by the tool runner (the beta helper in Anthropic's SDKs that executes tools and loops requests to Claude for you) returns a large amount of data, such as document search results, adding `cache_control` to that tool result lets prompt caching reuse it on subsequent Claude API calls. How you attach the marker depends on the language. Python, TypeScript, PHP and Ruby can set it on the `tool_result` block itself. Go and Java set it on the inner text block the tool returns. The C# runner currently offers no hook to alter the `tool_result` block.